Four bars rather than eight is the expected look of the revenue growth chart in the earnings preview, even though eight quarters of data are fetched. Year-over-year growth needs a figure from the same quarter a year earlier, and usually only the latest four quarters have one available. Any quarter lacking that comparison is dropped from the chart. The earnings-preview-single skill in the S&P Global plugin sets this condition for its Figure 3, Revenue Growth y/y %.